**Where the snapshot's mappings, cutoffs and layout are kept**

To learn which connector tool supplies which metric, and what the fallbacks are, Claude reads `reference/data_sources.md`; added sources such as Shopify and the ledgers are mapped in `reference/v2_sources.md`. Green, yellow and red cutoffs, tunable per owner, sit in `reference/thresholds.md`. The exact markdown structure, which must not be deviated from, is in `reference/output_template.md`. Known failure modes involving QuickBooks states, Gmail auth and Slack write are collected in `reference/gotchas.md`. All five files support the business-pulse skill in Anthropic's small-business plugin.